BillingMart's MCP server, which connects Claude to a BillingMart workspace, names access to accounts receivable, accounts payable and financial reports among its key features. The reporting tools shown in its Claude marketplace listing include the following:

```
ar_ageing_report
ap_ageing_report
cash_forecast
collections_insights
accounting_export
```